An invention can often be declined, whatever the legal doctrine says, simply because its technology area is absent from the company's list of tech areas of interest. Its worth also depends on its place in the product: technology that forms part of the product's differentiation (core) counts for more than technology incidental to a side feature (peripheral). Both considerations are applied by the strategic-value screen of `/ip-legal:invention-intake`, a skill in the ip-legal plugin of Anthropic's claude-for-legal repository, which takes the list of areas from the company's practice profile.